**Avoiding double bullets and huge gaps on generated slides**

Double bullets on a slide built with `pptxgenjs` come from typing a literal `•` into the text; the bullet should come from `bullet: true` on each item instead. Huge gaps between bulleted paragraphs come from `lineSpacing`, where `paraSpaceAfter` is the option to use. One more setting completes the pattern: `breakLine: true` goes on all array items apart from the final one. These list rules appear among the `pptxgenjs` gotchas in the `pptx` skill of Anthropic's anthropics/skills repository.